An on-call engineer at a webinar company finds the pre-call device check misbehaving shortly before a launch. He wants a fast checklist, and he also wants to know which configuration values the project may use. The check is built on the Zoom Probe SDK, and the probe-sdk skill in the partner-built Zoom plugin for Claude, in Anthropic's knowledge-work-plugins repository, includes a file for each need.

`RUNBOOK.md` is a 5-minute preflight and debugging checklist, listed under the skill's Operations heading. The file `references/environment-variables.md` covers optional `.env` keys and how to source their values. The skill describes those keys as optional. Both files also appear among its quick links, along with `troubleshooting/common-issues.md`. He can open the runbook for the checklist and turn to the environment variables file for the configuration question.